A developer of a patent search product has decided that his agent should hand large prior-art reviews to many agents working in stages in the background. He knows the behavior he wants but not which setting switches it on.

In Claude Managed Agents this is called dynamic workflows: the agent runs many agents in phases as a background workflow run. The switch is the `multiagent` configuration on the agent:

```
multiagent: {type: "multiagent_20261001", workflows: {type: "enabled"}}
```

There are two `type` values to get right. The outer one is `"multiagent_20261001"`, and the one inside `workflows` is `"enabled"`.

An agent is a persisted, versioned configuration created once with `POST /v1/agents`. Because his agent already exists, he changes it with `POST /v1/agents/{id}`, which creates a new version. Running sessions keep their pinned version, and new sessions get the latest unless pinned explicitly.